`jwks_polling_disabled_at` is a read-only String attribute of the `anthropic_federation_issuer` data source in the Anthropic Terraform provider. When it has a value, Anthropic's JWKS poller has paused polling for that issuer after repeated fetch failures. JWKS refers to the JSON Web Key Set from which the issuer's signing keys are obtained.

```hcl
output "polling_disabled_at" {
  value = data.anthropic_federation_issuer.example.jwks_polling_disabled_at
}
```